**Q: Why doesn't claude-for-manufacturing just report one end-to-end number for Chain 5?**

One blended figure would hide which half moved. Chain 5's headline metric is the time from an escape, when nonconforming parts reach a customer, to the issue of an alternate-source request for quotation. The supplier-caused flag contract splits that time at `determination_made_at` into an investigation segment and a sourcing handoff segment, and it calls the segmentation deliberate, "not an accounting nicety". Its illustration is hypothetical: if the plugin cuts the handoff from two weeks to two days, the improvement has to show up while the investigation still takes a week.